The executor-advisor pattern and the orchestrator-worker pattern on Claude Platform are told apart by the content of the handoff between models. Under executor-advisor, the executor hands off hard decisions by escalating them to an advisor. Under orchestrator-worker, the orchestrator hands off bulk work by delegating it to lower-cost workers. Both are multimodel strategies, which pair a lower-cost model with a frontier model so that most tokens are billed at the lower rate. They share that goal while moving different kinds of work.